Mei's Node.js MCP server is live on npm, yet her attempt to list it keeps failing to show that the package is hers. She tried adding a note to the README, and nothing changed.

For npm packages, the MCP Registry (in preview) looks in `package.json`, and specifically at a property called `mcpName`. That property MUST be identical to the server name given as `name` in `server.json`. If Mei's `server.json` says `"name": "io.github.username/email-integration-mcp"`, her `package.json` needs:

```json
{
  "name": "@username/email-integration-mcp",
  "version": "1.0.0",
  "mcpName": "io.github.username/email-integration-mcp"
}
```

The value is the server name, and the npm package name `@username/email-integration-mcp` stays in the ordinary `name` field. README strings are the ownership method for PyPI and NuGet packages; for npm, the check is `mcpName`.